A new associate has been handed the name of a logistics business and asked whether the firm has come across it before, and whether a deal was ever recorded. Metal, listed in the Claude marketplace, gives Claude six tools for companies and deals. Four concern companies:

- `list_companies`
- `search_companies`
- `list_company_tags`
- `get_company`

Two concern deals: `search_deals` and `get_deal`. Going by the names, `search_companies` fits the first half of the associate's question and `get_company` retrieves a single company, while `search_deals` and `get_deal` form the matching pair for deals. The two groups are not symmetrical. Companies have a listing tool and a tag tool, but the Metal listing shows only a search tool and a get tool for deals.